**Q: How do I disable `/feedback` reports in Claude Code? Claude API.**

Set the environment variable `DISABLE_FEEDBACK_COMMAND` to `1`:

```bash
export DISABLE_FEEDBACK_COMMAND=1
```

On the Claude API, `/feedback` reports are on by default. Running the command sends Anthropic a copy of your conversation history, including code, and `/bug` and `/share` submit through the same path.

Don't confuse this variable with `CLAUDE_CODE_DISABLE_FEEDBACK_SURVEY`. The names look alike, but that one controls the session quality survey, the "How is Claude doing this session?" rating prompt. On Amazon Bedrock, Google Cloud's Agent Platform, Microsoft Foundry and Claude Platform on AWS, `/feedback` reports are already off by default.